Even a well-known brand name can fail silently in an S&P Global lookup, so a company named by the user gets no exemption from checking. Such companies join the digest's coverage list directly, and each one is still run through pre-validation triage with `get_info_from_identifiers`, like the seed companies chosen for a sector. This requirement is part of how the S&P Global plugin's funding-digest skill builds its company universe.